Thinking blocks piling up in an agent's transcript call for one strategy and outdated tool output calls for another. On the Claude API, both are set in `context_management.edits` under the context editing beta, `context-management-2025-06-27`. For thinking blocks, the type is `clear_thinking_20251015`. For tool results, the type is `clear_tool_uses_20250919`. If the arguments that Claude passed in its `tool_use` blocks should go as well, the tool strategy accepts an optional flag, `clear_tool_inputs: true`.